**What Hardware Buddy folder push sends, and in what order**

Folder push, the part of the Hardware Buddy BLE protocol that streams a dropped folder from the Claude desktop app to a device, sends every regular file in that folder. It does not recurse into subfolders, and it skips dotfiles. The desktop base64-encodes each chunk of data and waits for the device's ack before sending the next message. The device decodes each chunk and appends it. Since the protocol is sequential, there is no need to buffer whole files.